AI Fluency for Scientists (beta) on Claude Academy teaches that AIs tend to give generic answers unless they have context about your work. The course shows what an AI needs to know to be helpful and how to make that context persist between sessions. The intended result is an AI that already knows your research, your methods and your goals.